# Two refusals, two remedies: when `ant apply` declines a deployment

In the normal case, changing a Claude Managed Agents resource with Anthropic's `ant` CLI is uneventful. You edit the file and run `ant apply` again. An agent gains a new version, and whatever references the changed resource, such as a deployment that names the agent, is updated during the same run. Sometimes the run refuses a deployment instead, and `ant --version` helps tell the two causes apart.

| | Older client | Paused state changed |
|---|---|---|
| Versions | Some releases before 2.18.0 | 2.18.0 and later |
| What you see | A deployment nobody edited is refused | A deployment paused or unpaused since its last apply is refused |
| Cause | The `async_tools` field in the deployment's response is read as an edit | The deployment's paused state differs, including when the server paused it after a failed run |
| Remedy | Upgrade `ant` to 2.18.0 or later | Apply with `--force`, after a check |

The first refusal is a false alarm that an upgrade removes.

The second needs judgment on every occurrence. Before `--force` is added, the user should confirm that nobody made other changes to their resources. An earlier confirmation doesn't carry over to the next forced apply.

Coding agents have an extra rule here. In a shell with no terminal, `ant apply` only prints its plan and exits unless `--yes` is passed, and `--yes` expresses the user's approval. An agent that meets a refusal should therefore show the user the dry-run plan, explain the pause, and wait. It adds `--force` and `--yes` only once the user has checked and said to go ahead, and it never adds `--force` on its own initiative.